While prototyping a houseplant-care helper, a developer keeps chatting with Claude Haiku 5.5 on claude.ai and trying to guess what instructions it was given there. Her co-founder separately asks what safety testing the model went through before release.

Neither question needs guesswork, because Anthropic publishes both documents. The system prompt that Claude Haiku 5.5 uses on claude.ai and the Claude apps appears in the Claude Platform release notes at https://platform.claude.com/docs/en/release-notes/system-prompts/claude-haiku-5-5. It answers the developer's question about those apps.

The co-founder wants the Claude Haiku 5.5 system card, a document covering the model's safety evaluations and deployment decisions. It is at https://www.anthropic.com/document/claude-haiku-5-5-system-card.

For writing the helper's own prompts against `claude-haiku-5-5`, the guide Prompting Claude Haiku 5.5 describes behavioral differences and prompting patterns specific to this model.